**Q: Fastest way to see what changed in a given round without digging through folders?**

Open the hill-climbing report in the full viewer, go to Summary and click the variant's row. That opens the diff drawer, which renders the round's `vN/change.patch`, the diff saved when the change was applied to your Claude app before the eval was rerun (`vN` is that round's folder). The drawer shows whatever the patch contains, so cut patches against your real source paths and the hunks will read as edits to your own repo. Note the condition: the drawer is a feature of the full viewer, as opposed to the lite report, which shows only the primary metric.